Before a pilot at a regional newspaper, IT lead Hanne plans to switch on a catalog-wide install rule for two weeks and then clear it so the catalog goes back to having no rule at all.

The second half of that plan won't work. In the Plugins API for Claude Enterprise organizations, the Update Plugin Marketplace endpoint (`POST /v1/organizations/plugin_marketplaces/{marketplace_id}`) takes the marketplace default in the body parameter `default_installation_preference`, of type `BetaPluginInstallationPreference`. Four values are valid: `required`, `auto_install`, `available` and `not_available`. After a value has been set, Hanne may replace it with another of the four, but she cannot remove it. She should therefore pick the value she wants once the pilot ends and send it in a second request:

```json
{
  "default_installation_preference": "available"
}
```

The request uses an Admin API key with the `write:plugins` scope.